To have Prettier format every file that Claude writes or edits in Claude Code, a single hook has to respond to two tools, Write and Edit. Anthropic's example attaches the following command to PostToolUse, the hook event that follows a successful tool call:

```
prettier --write "$CLAUDE_TOOL_INPUT_FILE_PATH"
```

Both tools are then covered by joining their names with a pipe in the hook's tool filter, giving `"matcher": "Write|Edit"`. This is the matcher's pipe syntax.